**Questions and answers: which agents can a Managed Agents agent draw on?**

These answers describe the read-only `multiagent` attribute of the `anthropic_beta_agent` data source in the Anthropic Terraform provider, a public beta that may have breaking changes.

*What separates an inline agent from a predefined agent?*
A predefined agent has been saved, and the configuration resolves each one to a specific version. An inline agent is never saved. It is defined either when an agent spawns session threads or in the plan of a workflow run.

*Where does the data source show what a workflow run may use?*
The place to look is `multiagent.multiagent_20261001.workflows.enabled`, which has two attributes. The list `predefined_agents` holds the saved agents available to a run's plan, each at a resolved version. The attribute `inline_agents` states whether the plan can define unsaved inline agents.

*What does the coordinator block list?*
`multiagent.coordinator.agents` is the list of agents that the coordinator may spawn as session threads, each resolved to a specific version. Its entries come in two kinds, `agent` and `advisor`.

*How do those two kinds of entry differ?*
An `agent` entry is identified by `id` (String) together with `version` (Number). An `advisor` entry has only `model` (String), the advisor model id.

*What if the agent has no multiagent setup?*
For a single-threaded agent, `multiagent` is null.